**Running without extended thinking on the Anthropic API**

To run a Claude Code session on the Anthropic API with extended thinking (pre-response reasoning) switched off, the model choice comes first. Aliases, the short names like `sonnet` that stand in for a version, resolve to models that don't let you disable thinking. Name a model that does allow it by its exact ID instead, such as `claude-haiku-4-5`, `claude-opus-5`, or `claude-sonnet-5`, and then turn thinking off.

```bash
claude --model claude-opus-5
```